One finding is usually more urgent than the sourcing package that the claude-for-manufacturing skill `supplier-quote-request` prepares. It appears when the supplier blamed for a defect is also the only supplier qualified for that part. The supplier-caused flag contract, which passes the determination from `root-cause-capa` to the sourcing skill, directs the skill to treat that condition as the finding and raise it. The contract's name for it is single-source risk.